SSH jobs from the standalone Claude Science app, meaning jobs that Claude sent to a cluster or server over SSH, don't stop when access to the app ends. Each one continues until it finishes or hits its time limit. Their results, however, are not transferred to Claude automatically, so the person who ran them has to collect the output from the cluster or server. App access ended on December 16, 2026, or January 8, 2027 for Enterprise.